**Rules for writing an `atom` call**

`atom`, imported from `'claude-code'`, names a `$.state` value and its default in a Claude Code mod. Two rules govern how the call is written. Its `plugin` and `key` have to be string literals, since `claude plugin validate` reads them from the mod's source code. The result of every call also has to be held in a `const`. Declaring it with `let` makes validation fail with the message `takes a source the scan can read`. A call that follows both rules:

```javascript
const count = atom({ plugin: 'hello-tabs', key: 'count' }, 0)
```